**Q: I just joined a pharma company and noticed that the statisticians' systems are pretty old. What do systems like that hold back?**

Anthropic's Code Modernization Playbook describes two constraints in healthcare and pharma. First, statistical computing systems running SAS or proprietary languages often lack the flexibility to incorporate modern AI and machine learning (AI/ML) capabilities, which could potentially accelerate drug candidate identification or improve trial outcome predictions. Second, researchers frequently run into outdated technical limitations, such as batch processing requirements for genomic data that contemporary systems can handle in real time.

The playbook says this matters because speed to market can influence both patient outcomes and revenue potential measured in billions.